A game developer named Sofia tried a vulnerability scanner in Claude Code while evaluating tools for her studio. The evaluation is finished, and she wants the add-on off her machine. Her first idea is to hunt through folders and delete whatever looks related.

The Claude Security plugin, which scans a codebase for vulnerabilities inside a Claude Code session, has two proper ways to be removed. Inside Claude Code, Sofia can open the plugin menu and uninstall it from there:

```text
/plugin
```

Outside a session, she can run one command in her terminal:

```bash
claude plugin uninstall claude-security
```

The menu suits her when a session is already open, and the terminal command saves her from starting one. If the studio wants the plugin back, `/plugin install claude-security@claude-plugins-official` at the Claude Code prompt installs it again.